**I've always grabbed `content[0]` as Claude's reply. After moving to `mcp-client-2026-09-15` that broke. What's the fix?**

Select blocks by their `type` and stop relying on position. With the beta MCP connector, which connects the Messages API to remote Model Context Protocol servers, the `mcp-client-2026-09-15` and `mcp-client-2026-11-21` headers can put `mcp_tool_listing` blocks at the start of a response. These blocks record the tools each server returned, so `content[0]` may be a listing.

In the Python SDK, with `first` as the response from `client.beta.messages.create`, this finds the listing wherever it sits:

```python
listing = next(block for block in first.content if block.type == "mcp_tool_listing")
```

The same check works for any other block you want, such as `mcp_tool_result`: compare `block.type` with that name.